The **Configuration sync issue** banner can appear in older Claude Desktop versions connected to Claude for Government. On versions earlier than 1.34493.0, it can be how an ended Claude for Government session shows up. Versions earlier than 1.32352.0 also show it when they ask for the **Apply settings from your organization?** approval, with this text:

```
bootstrap response is missing required field(s): inferenceGatewayBaseUrl
```

Update the app to the latest version, then sign in again or answer the prompt.